# On-call handover: the transparency log verifier

You are taking over alerts from `axt-verify run`, which checks our Access Transparency transparency log. The log is a beta Compliance API feature: an append-only, signed record of Access Transparency events, summarized by signed checkpoints.

**Retry without escalating**

- Exit status `3` means the run did not complete. Causes include an unexpected response, and network errors, rate limiting or server errors that outlasted the retries. What was verified is already in the state file.
- A `404` on an inclusion proof for a freshly served event means no checkpoint covers its position yet. Retry after a short delay.
- For a newly enabled organization, `3` with `404` responses is expected until its first Access Transparency event creates the log.

**Escalate once waiting has not helped**

- A `3` persists after a run has previously succeeded.
- An event's proof is still unavailable a day later.
- The endpoints still return `404` more than a few days after the Activity Feed first shows such an event, whether or not it carries `transparency_log_leaf_index`.

**Check the release first**

When all new events fail together on proofs that do not reproduce the signed root hash, see whether the newest release is installed. If not, copy the state file, keep the copy and the output, and run the newest release on the original `--state` file. Failures on the newest release are a security finding.

**Report as a security finding (exit status `1`)**

- An event inside the run's window differs from an earlier run's record: different leaf bytes, a different index, or no index.
- One activity `id` appears at two indices, or twice at one index with different content, within one run.
- A proof comes back for another `leaf_index`.
- An event is still pending after 24 hours.